`find_standard_statement`, the standards lookup tool of the Learning Commons Knowledge Graph, can return nothing for a code search. The `k12-lesson-plan-creation` skill reads an empty result as a probable mismatch between the format of the code supplied and the format the graph uses. Its instruction to Claude is to fall back to keyword search:

```
find_standard_statement(keywords=["<word or phrase>", "<word or phrase>", …], academicSubject="<subject>")
```

Those results include real `code` values, which show the correct format and can be used to retry the code search.